**Do I keep `media_type` when switching to an image link?**

*I copied my base64 block and I'm editing it to use a hosted JPEG. I assumed the link goes in `data` and `media_type` stays. Correct?*

Neither key belongs to the documented URL example for the Claude API. A URL image source has two keys: `"type"` set to `"url"`, and `"url"` holding the address of the image hosted online. As a Python image block:

```python
{
    "type": "image",
    "source": {
        "type": "url",
        "url": "https://platform.claude.com/docs/images/vision-example.jpg",
    },
}
```

`media_type` and `data` come from the base64 form. Hold on to that base64 code if you deploy to Amazon Bedrock or Claude Models on Google Cloud (Google managed), because URL sources cannot be used on those platforms.